**Surely cron scheduling for Claude agents is generally available on the main API by now, with only the cloud versions in beta?**

It's beta everywhere it's offered. Scheduled deployments, the Claude Managed Agents feature that starts agent sessions on a cron schedule, are available on three platforms, and each carries beta status: the Claude API, Claude Platform on AWS, and Claude Models on Google Cloud (Anthropic managed). The first-party Claude API is no exception. The beta header for the feature is `managed-agents-2026-04-01`. In the Python SDK, the create method is `client.beta.deployments.create`.